**I saw the Google Compute Engine plugin on the Claude marketplace. I'm assuming it only helps with the initial deployment of machines, not with running them afterward. Right?**

No, it covers both. The Claude marketplace listing for the Google Compute Engine MCP server says it "Enables you to agentically manage your cloud compute infrastructure spanning deployment and operations." By the listing's own description, then, the scope reaches past first setup into operating what you've deployed. The tool list reflects that range: `create_instance` sits alongside tools such as `start_instance`, `stop_instance`, `reset_instance` and `get_disk_performance_config`.